**I tried `/v1/organizations/plugins/{plugin_id}/versions/latest/content` to grab the newest zip of a plugin. Shouldn't `latest` work there?**

On that endpoint it doesn't. Download Plugin Version Archive, part of the Plugins API for Claude Enterprise organizations, does not accept `latest` as the version. The path is `GET /v1/organizations/plugins/{plugin_id}/versions/{version}/content`, and its two path parameters both take IDs:

- `plugin_id`: the ID of the Plugin, prefixed `plugin_`
- `version`: the ID of the Plugin Version, prefixed `pluginver_`

Replace `latest` with the `pluginver_` ID of the specific version you want, and the endpoint returns that version's `.zip` archive.